Amazon Bedrock (bedrock-runtime) lists exactly the beta headers that Amazon Bedrock does for fallback credit: `fallback-credit-2026-07-01` or `fallback-credit-2026-06-01`. Claude Platform on AWS follows the Claude API instead, with four choices: `fallback-credit-2026-07-01`, `server-side-fallback-2026-07-01`, `fallback-credit-2026-06-01` or `server-side-fallback-2026-06-01`. Fallback credit is a Messages API beta on all three. A refused request returns a token, and a retry on another model that sends it is billed as though the conversation had started on that model.